`classifySupportRequest()` is the name that the ticket classification function takes in the TypeScript, Go, Java and PHP versions of Anthropic's Claude ticket routing guide. Python spells it `classify_support_request()`, and C# spells it `ClassifySupportRequest()`. The function receives the ticket text as a string, called `ticket_contents` in Python, `ticketContents` in TypeScript, C#, Go and Java, and `$ticketContents` in PHP.